**A colleague told me the "Verified" label on the myiDecide Builder plugin means Anthropic has confirmed who the developer is. Is that right?**

Yes, your colleague has it right. In the Claude marketplace, the myiDecide Builder plugin shows Verified as its developer tier, and the marketplace explains the label this way: "Verified plugins come from developers whose identity Anthropic has verified." For this plugin, which builds and edits interactive myiDecide presentations, the developer in question is iDecide Interactive. The wording of the tier concerns the identity of the developer behind the plugin, so it tells you that Anthropic has checked who iDecide Interactive is.